The team behind a warehouse inventory assistant kept reasoning short on Claude Sonnet 5.5 and capped output at 4096 tokens. They want similarly light reasoning after moving to Claude Opus 5.6.

Their old Messages API request used `between_tools`, the thinking type that turns off up-front thinking on Claude Sonnet 5.5:

```json
{
  "model": "claude-sonnet-5-5",
  "max_tokens": 4096,
  "thinking": { "type": "between_tools" },
  "messages": [{ "role": "user", "content": "..." }]
}
```

Claude Opus 5.6 returns a 400 error for that type. The migrated request drops `thinking`, sets a lower effort level (effort controls how much the model thinks), and raises `max_tokens`:

```json
{
  "model": "claude-opus-5-6",
  "max_tokens": 16000,
  "output_config": { "effort": "low" },
  "messages": [{ "role": "user", "content": "..." }]
}
```

The higher limit leaves room for thinking, since thinking tokens on Claude Opus 5.6 count toward `max_tokens`.